During a week-long review of its batch tracking software, a craft brewery wants every real question investigated by several agents and double-checked. The developer's blunt instruction also launches helpers when someone types "thanks" or asks to fix one misspelled label.

The `Workflow` tool in Anthropic's orchestration mode example for the Claude API (Python SDK) draws this line in its description. Orchestration mode is a session-level switch, announced by a mid-conversation system message on models and platforms that support those. While it is on, this text applies:

```python
"Standing consent: while a system message confirms orchestration mode is on, that "
"opt-in is standing. Author and run a workflow for every substantive task by default, "
"and lean toward verifying findings adversarially. Work solo only on conversational "
"turns or trivial mechanical edits. When a system message says the mode is off, "
"revert to the opt-in rule above."
```

Adversarial verification means a second wave of agents checks the first wave's findings. One request can spawn many subagent conversations, so the mode suits work that justifies the cost.